By chapter thirty, a literary translator's workbench has a puzzle in its logs. Usage data shows healthy prompt cache reads on the Claude API, yet each outgoing request is larger than the one before, and replies seem slower to start.

Nothing is broken. Unless a message thread is in use, each Claude API call uploads the entire conversation, and the API handles all of it again before the model begins. A cached prefix changes what the model has to reprocess. It does not change what travels over the network.

A message thread targets this remaining delay by letting every call after the first send just the new messages. It suits many calls over one growing, append-only history, provided the gaps between calls are shorter than a thread lasts. An SDK helper or tool runner can add `thread` on its own, so inspecting a request as sent shows whether one is already active.